**Routing Bedrock traffic through a VPC endpoint or gateway proxy**

When Bedrock requests from Claude Desktop on 3P, the third-party inference setup of Claude Desktop, should go through a VPC endpoint or a gateway proxy, the administrator provides a URL that starts with `https://`, followed by the host and whatever path it requires. If the host is one of Amazon's Bedrock Mantle hosts, that path is `/anthropic`. This string belongs in `inferenceBedrockBaseUrl`, a key that has existed since version 1.2581.0.